A beekeeping supplier's bot stops correctly when a step breaks in its desktop stock program, but it pads the unrun steps with "OK" to fill out the reply. The reply then reports quantities as entered when they never were.

The computer use tool (`computer_toolset_20260801`) on the Claude API defines three kinds of answer for a batch action, meaning several calls in one response, that fails midway:

- Actions that succeeded get their normal result.
- The action that failed gets `is_error: true` and a text description of the problem, such as "The stock window was not responding."
- Every later action gets `is_error: true` and exactly `Not executed: an earlier computer action in this turn failed.`

All of them carry `"toolset_name": "computer"` and travel in the next `user` message. From these results `claude-opus-5-6` can tell completed, failed and skipped actions apart, and it replans on its next turn.